A film festival's scheduling tool was split into two agents: one crunches screening times freely, and the other posts to the venue-booking server under supervision. The developer assumed that one agent means one set of approval rules.

A single agent in Claude Managed Agents (beta) can do both. Its `tools` array can hold an `agent_toolset_20260401` entry and an `mcp_toolset` entry (the tools of an MCP server), each with its own `default_config.permission_policy`. In Python:

```python
tools=[
    {
        "type": "agent_toolset_20260401",
        "default_config": {"permission_policy": {"type": "auto"}},
    },
    {
        "type": "mcp_toolset",
        "mcp_server_name": "venues",
        "default_config": {"permission_policy": {"type": "always_ask"}},
    },
]
```

Agent toolset calls are allowed, denied, or referred to you by the server, while every booking call waits for approval. The name `venues` has to match a `name` in `mcp_servers`.